**Checking a teammate's pull request, or your own work in progress**

Before approving a teammate's pull request, you can have Claude Code review it by giving the PR number to a review command. The same command gives quick feedback on your own changes while you're still iterating. It runs locally in your session, takes between a few seconds and a few minutes, and is invoked as `/code-review`.